**Q: Where does the Claude API memory tool store its data? I figured Anthropic keeps it in my account somewhere.**

Storage is on your side. The memory tool is client-side: Anthropic defines its name, schema and usage pattern, but you implement the storage backend. From Claude's point of view there is a `/memories` directory that it reads from and writes to. Those reads and writes arrive as tool calls, and your harness (the application code that handles tool calls) executes them against the backend that you built. Reach for the tool when Claude needs to save context across sessions, for example so that an agent can write notes today and read them in a new conversation later.